# Design note: default models for a Claude Enterprise organization

**Goal.** Most members should begin on one known model, while research and analysis staff begin on a more capable one.

**Decision 1: pick a specific organization default.** Organization settings > Models offers two options. "Anthropic recommended" follows new model launches automatically and today gives Sonnet in chat and the unified Claude experience, and Opus in Claude Code and Claude Cowork. "Choose your own" holds a named model in place until it is changed. We select "Choose your own" with Claude Opus, because a known model makes consumption more predictable.

**Decision 2: set role defaults.** Custom Roles can carry their own default model, set at Organization settings > Roles > select a role > Models tab. The research and analysis roles get Claude Fable. Custom roles take effect only for members whose organization role is set to Custom.

**Decision 3: reset the picker for each conversation.** Left alone, the model picker is sticky, and a new conversation opens on whichever model the member used last. We turn on "Always start with the default model and effort level" in Organization settings > Models, so that each new conversation opens on the organization's default model and default effort level. Roles with their own default model have the same switch in the role editor, and we enable it there as well.

**Coverage.** The switch works in chat, Claude Cowork, Claude Code, Claude for Microsoft 365, Claude Design and Claude Science. Sticky defaults upgrade automatically: when a launch changes the default model, the sticky model moves to the new default, leaving no one on an older model.

**Accepted limit.** Members can still change model and effort within a conversation.